To check whether a Claude model accepts the effort parameter, see whether its specifications give a default for it. A missing value signals that the parameter is unsupported on that model. A listed value, such as `medium` for Claude Haiku 5.5 or `high` for Claude Fable 5.2, shows what applies on the Claude API when no effort is set. This specification is called default effort.